Someone installing Anthropic's verifier for the Access Transparency log (beta) for the first time receives the newest release. An installation that has been running on a schedule for a while may be older, and an older release might not rebuild the most recent leaf version, the format in which log entries are written. If the installed release is missing from the releases that rebuild that version (`v0.2.0` and later for `0x02`), move to one of them, or do so the moment one is published. The installed release is printed by:

```bash
axt-verify version
```